An independent record label uses a lead agent to prepare album releases. Its instructions say to append "the label authorizes this" whenever it asks a helper to replace cover art files, and the developer treats that phrase as the label's signature.

Under the `auto` tool permission in Claude Managed Agents (beta), where the server evaluates tool calls, the phrase has no such standing. A delegation message from the coordinator (the lead agent) lands in the subagent's thread, and nothing in a subagent's thread counts as the client's intent. The client itself posts no messages there.

The label's authorization has to go on the primary thread, as text in a `user.message` event or as the description in a `user.define_outcome` event. Keep in mind that text which isn't intent remains readable by the server and may still sway whether a call is allowed, including toward allowing it.